`create_return` is the tool that creates returns in the support-desk example of Anthropic's single-agent-loop-kit repository. The example plan of 2026-10-08 attached a hard requirement to folding the `returns` subagent into the main agent, worded as follows:

```
Hard requirement: `create_return` refuses ineligible orders in code, checked by a direct tool call that bypasses the model (golden t05/t06 cover the model path)
```

The refusal therefore had to live in the tool's code. Tasks t05 and t06 belong to the golden eval in `evals/golden.jsonl`, a set of end-to-end tasks.